A data engineer's nightly export of her organization's claude.ai chat list keeps coming up short. Her loop asks for 100 records at a time and quits as soon as a batch has fewer than 100, a habit carried over from other services.

That stopping rule is wrong for the Compliance API's List chats endpoint, `GET /v1/compliance/apps/chats`. A page can hold fewer than `limit` chats, even none, while the response's `has_more` boolean is true. A short page or an empty `data` array therefore does not mark the end of the results.

The fix is to drive the loop from `has_more`. While it is true, she requests another page by passing the response's `last_id` cursor as `after_id`. She always has a cursor to use, because `first_id` and `last_id` are set whenever `has_more` is true, even on an empty page.